A furniture-removal company buys its AI access through Microsoft, and a developer is asked to have Claude turn crews' rough notes into tidy job summaries inside the PHP dispatch system. He copies `new Client()` from a basic example and wonders how to point it at Microsoft's platform.

The Anthropic PHP SDK has a dedicated class for Microsoft Foundry: `Anthropic\Foundry\Client`. The way to create it is the static constructor `Anthropic\Foundry\Client::withCredentials()`, a method called on the class itself.

The construction style is worth checking for each platform, since it varies across the SDK. `Anthropic\Vertex\Client` uses `::fromEnvironment()`, and `Anthropic\Bedrock\MantleClient` uses `new` with a named argument. For Foundry, the dispatch system replaces the copied line with a call to `::withCredentials()` on the Foundry class.